Two tickets land on the developer of a crossword-puzzle generator. One says a finished batch never got its wrap-up from the agent. The other says grading of a different batch has not started. Both sessions run on Claude Managed Agents (beta) with dynamic workflows, where the agent starts workflow runs and takes a turn on each run's ending notice, the server's message that the run is over.

The first session has a budget, an amount in cents ("500" is $5), and it is paused at that budget. A run that ends during such a pause gets the agent's turn only after the budget is raised or removed.

The second session has an outcome defined through `user.define_outcome`. No evaluation starts while a run is running, so the delay is expected. The agent's turn on the run's ending notice can start one.